Hana, a helpdesk lead at a robotics firm, added her organization's ID to a new list in the managed settings so that engineers could use their API keys again. Nothing changed: Claude Code still refuses to start when `ANTHROPIC_API_KEY` is set. The file contains both settings:

```json
{
  "forceLoginOrgUUID": "xxxxxxxx-xxxx-xxxx-xxxx-xxxxxxxxxxxx",
  "allowedAdminConsoleOrgUUIDs": ["xxxxxxxx-xxxx-xxxx-xxxx-xxxxxxxxxxxx"]
}
```

The first line is the problem. While `forceLoginOrgUUID` is set, Claude Code ignores `allowedAdminConsoleOrgUUIDs`. It also doesn't start a session that has `ANTHROPIC_API_KEY`, `ANTHROPIC_AUTH_TOKEN`, or `apiKeyHelper`.

Hana removes `forceLoginOrgUUID` and keeps `allowedAdminConsoleOrgUUIDs`, which names her Enterprise Admin Console organization on computers that need a key and requires Claude Code 2.1.336 or later. If `forceLoginMethod` appears in the managed settings, she removes that too, because it also stops sessions that have an Anthropic API key.